**Q: `"workflows": {"type": "enabled"}` is set. Done, right?**

One step remains. On a Claude Managed Agents (beta) agent, that setting gives the agent the ability to start dynamic workflow runs, which spread many-piece work across agents. It should also be prompted to use that ability, so always put a line in the `system` prompt that says when a run is called for. In Python:

```python
agent = client.beta.agents.create(
    name="Source Checker",
    model="claude-opus-5-6",
    system="You check sources. When asked to check many sources, start a workflow run that reads them in parallel and combines the findings. Check one or two sources yourself, without a run.",
    multiagent={"type": "multiagent_20261001", "workflows": {"type": "enabled"}},
)
```

There is a second route as well: a user can ask for a run directly in a `user.message`. That option doesn't replace the system-prompt line.